A mobile developer works in a single repository shared with payments, search and infrastructure teams. He never edits their code and doesn't want their Claude Code conventions taking up his sessions.

Anthropic's June 18, 2026 article on steering Claude Code offers two measures for monorepos. The first is structural: give each team's directory its own subdirectory CLAUDE.md, the markdown file of project instructions, so teams load only their own conventions. Such a file loads when Claude reads a file under that directory, not at session start.

The second is a setting. Developers can use `claudeMdExcludes` to skip CLAUDE.md files from teams whose code they never touch. The mobile developer can ask each team to keep its conventions in its own folder, then use `claudeMdExcludes` to skip the other teams' files.